**People keep telling me they've hit their cap. Is there somewhere in Claude to see how many members are being stopped by spend limits?**

Go to Organization settings > Usage and look at the "Blocked by a spend limit" section at the top of the page. It shows how spend limits are affecting your Claude organization. The section is built for usage-based Enterprise plans, so how much it tells you depends on your seats. If your organization has no usage-based seats, the only thing it displays is how many members are blocked or close to their limit right now.